**Q: Zoho Show plugin for Claude: how many tools, and how are they organized?**

The Claude marketplace listing for the Zoho Show plugin shows 24 tools. One of them, `createPresentation`, stands alone. The other 23 share the prefix `createSdkPresentation`, and the word that follows the prefix sorts them into three groups. Five are Anchoring tools, such as `createSdkPresentationAnchoringAlign`. Three are Data tools, such as `createSdkPresentationDataValidate`. The remaining 15 are Slide tools, such as `createSdkPresentationSlidePicture` and `createSdkPresentationSlideTextEdit`. Slide is the largest group, and more than half of it consists of the eight tools whose names begin with `createSdkPresentationSlideTable`.